**Writing new eval cases for our Claude app is slow. Is that the only way to make a pass rate more trustworthy?**

No, there is a second lever: reps, the number of times each prompt is run. For a binary pass/fail metric, the half-width of the 95% confidence interval is roughly `1/sqrt(n·reps)`, where `n` is the number of test cases. The two numbers are multiplied, so raising either one narrows the interval. By that formula, 100 cases run once and 25 cases run four times both give a product of 100 and land near ±10 points. Reps only reduce the noise that they re-sample, though. If your runner builds a generated artifact once and reuses it for every rep, the variance of that build is left as it was.